Checking the order is the advice for US litigators who plan to use documents obtained in discovery, because protective orders and Rule 26(c) may restrict that use. Beyond the US and England & Wales, the advice is to check the local rule, since comparable restrictions commonly apply. Both pieces of guidance come from the `/claim-chart` skill, part of the litigation-legal plugin in Anthropic's anthropics/claude-for-legal repository.